**So I got through the whole flow for our AWS account in Anthropic's portal, hit Done, and landed on a page with a status I wasn't expecting. What's it supposed to say, and what now?**

Clicking **Done** in Anthropic's Verification Portal takes you to the cloud account's own page, and a successful link shows the status **Linked** there. That's the word to look for with an AWS account, a Google Cloud project, or an Azure subscription.

For a different status, or for an error, go to the Linked cloud accounts troubleshooting guide at https://platform.claude.com/docs/en/manage-claude/linked-cloud-accounts/troubleshooting. It matches what you see in the portal to the corresponding fix, so keep the exact status or error text in front of you.